A streaming client built on server-side fallback, the Claude API beta in which the API moves a classifier-refused request to another model, has three abilities. It can show text the moment it arrives, without waiting for the whole message. It can mark the position at which a second model took over. It can also determine which model answered, which may differ from the one named in `model`. All three assume a streamed request that includes the `fallbacks` field, sent to a supported model such as `claude-sonnet-5-6` or `claude-mythos-5-2`.